Suppose a developer is building an iOS app, or a macOS one, and wants it to talk to Claude directly from the user's device. Claude Platform has an authentication method for that situation. The developer registers the app, and the app calls the Claude API with a short-lived token for a single workspace, reaching Messages and token counting. The method is named App Attest.